In Claude Tag, a direct message (DM) with Claude runs on the user's own Claude account and uses the user's own connectors, which link Claude to that person's tools. Through them Claude can read the user's calendar, email, and files. Claude can also take action in those tools, and whatever it does there is done under the user's name. For that reason, the user should review the work before letting Claude send or change something.